# Who controls what when a provider hosts Claude's browser

A hosted browser service runs the browser for an agent built on the beta browser toolset in the Claude Python or TypeScript SDK. The browser shares no filesystem with the process running the SDK, which makes it a remote browser, in the same category as a browser in another container or one reached at a DevTools URL. Control divides as follows.

| Concern | Where it sits |
|---|---|
| URL policy | Your process |
| Request interception | Your process |
| `confirm`, the approval callable | Your process |
| Egress (the browser's outbound connections) | The provider |
| Host isolation | The provider |
| Session recordings, if the provider makes them | The provider, under its retention terms |

The egress row has a practical consequence. An egress policy that you wrote for your own infrastructure doesn't apply on the provider's host. The driver, which is the code that operates the browser, has a request hook, and that hook becomes your only check on what the browser requests. Find out what the browser's network can reach.

The recording row matters because a recorded session is another copy of everything Claude saw and typed.

Two secrets remain yours to handle: the provider's API key and the session's connection URL. The URL can contain a key, so it needs the same care as the key itself. Keep both out of logs, tool results, and error text. For example, a message about a failed connection should not include the address the driver tried to reach.